**Agent Skills is marked stable. Does that make it ZDR-eligible too?**

No, release status and data retention are separate matters. Agent Skills on the Claude API (folders of instructions, scripts, and resources that extend Claude's capabilities, used through the Messages API) is a stable feature. It is nonetheless not eligible for zero data retention, usually abbreviated ZDR.

What applies instead is the standard policy: Skill data is retained according to it. If you keep a table of Claude API features, the row for Agent Skills should read "stable" under status and "not eligible" under ZDR, with a note that standard retention governs Skill data.